After a reorganization, a brand protection manager finds that one part of his team's recorded setup is out of date while the rest is still right. Answering every onboarding question again would waste his morning.

The ip-legal plugin in Anthropic's claude-for-legal repository allows a partial redo. Its cold-start interview writes a practice profile, a plain text description of the user's IP practice, and the interview's closing note gives this command for re-interviewing just one part:

```
/cold-start-interview --redo <section>
```

He puts the part he wants revisited in place of `<section>`. A full re-interview is available separately as `/ip-legal:cold-start-interview --redo`, with no section named.

If the change is small, such as a new approver or a revised watch list, he can skip the interview and edit the config file directly at `~/.claude/plugins/config/claude-for-legal/ip-legal/CLAUDE.md`.